**Can a developer override our Claude Code policy by passing `--settings` or editing their own settings file?**

Generally no. Server-managed settings (fetched from Anthropic's servers on Teams and Enterprise plans) and endpoint-managed settings (deployed to devices through MDM, registry policies, or managed settings files) share the highest tier of the Claude Code settings hierarchy. A key that you set there takes precedence over the same key in a user's own settings files or in a `--settings` value, apart from the documented exceptions to managed settings precedence.

Allow rules need extra attention. A user's allow rules merge with the ones you manage, so developers can add to the list unless you lock it.